**Helm or Docker Compose for MCP Tunnels?**

*We have a Kubernetes cluster and also a spare VM with Docker on it. Which should host MCP Tunnels, and can I run Anthropic's setup untouched?*

Helm on Kubernetes is the method recommended for most customers of MCP Tunnels, the private beta feature that connects Claude to MCP servers in a private network. It automates tunnel provisioning and certificate renewal, and it stores credentials as Secrets. Docker Compose is the option for single-host or VM deployments. You have a cluster, so Helm is open to you, but choose whichever fits your infrastructure.

As for running it untouched, both are reference deployments. You are responsible for adapting them to meet your organization's security requirements.